**A refusal on Amazon Bedrock, a retry on the Claude API**

Picture a routing layer that receives a refusal from Amazon Bedrock and sends the retry to the Claude API, credit token included. Both platforms offer fallback credit in beta (`fallback-credit-2026-07-01`), but a token is good only where it was issued, so the retry fails with a 400 `invalid_request_error`:

```text
fallback_credit_token: was issued on a different platform
```

The router can direct the retry back to Amazon Bedrock and keep the token, or drop the token and stay on the Claude API.